The `anthropic_version` body field states the API version for a Claude request sent to Amazon Bedrock's `InvokeModel` API through an AWS SDK such as Boto3. The developer sets it in the request body by hand. Because of that, the default in the latest Anthropic SDK, API version `2026-10-21`, has no effect on these requests. That default matters for code that uses the Anthropic SDK itself, since Claude models numbered 4.6 or lower don't support it on Bedrock and can answer with a 400 error.